**Provider breaks that reach production unseen by CI**

Some provider breaks pass CI unnoticed and first show up in production. Credential and endpoint resolution is one area: a new precedence among `api_key`, `auth_token`, `profile` and the `ANTHROPIC_*` variables, a variable that stops being read, an added or dropped check on which organization or workspace the credentials act in, or different base URL handling. Others are reshaped request bodies, values routed to another API field or endpoint, a `Delete` that stops accepting a 404 as done, and a `Read` that keeps a resource that is gone. The Anthropic Terraform provider's REVIEW.md labels them "the same plan applies differently".